**`TUNNEL_DOMAIN` and `TUNNEL_TOKEN` in the manual MCP tunnel install**

`TUNNEL_DOMAIN` and `TUNNEL_TOKEN` are the shell variables that carry a tunnel's domain and token through the manual (no programmatic access) Docker Compose install of MCP tunnels on Claude Platform (research preview). Both values come from the tunnel detail page in the Claude Console. Copy the **Domain**, which has the form `abcd1234.tunnel.anthropic.com`. Click the eye icon beside **Token** to fetch the token, then use the copy icon.

```bash
export TUNNEL_DOMAIN=YOUR_TUNNEL_DOMAIN_HERE
export TUNNEL_TOKEN='eyJ...'
```